**Getting an email address for a session transcript**

*What's the right way to find out whose local session I'm reading? I only call the messages endpoint today.*

Take `session.user.id` from the messages response and join it against another Claude Compliance API call: either the local session list endpoint or the retrieve endpoint, `GET /v1/compliance/apps/sessions/local/{session_id}`. The messages endpoint doesn't resolve email addresses, so `session.user.email_address` is always `null` there, and that `null` doesn't mean the account was deleted.

If the list or retrieve endpoint also shows `null`, the account has been deleted or the user is no longer a member of an organization your key can read. `user.id` is always set. Local sessions run on users' machines, and the endpoints serve Claude Enterprise organizations only.